**After a Claude Managed Agents session ends, the transcript gets wiped because we're a ZDR organization, correct?**

That isn't how it works. Claude Managed Agents is a stateful resource, and its session transcripts persist until you delete them. Legacy zero data retention (Legacy ZDR), the arrangement in which Anthropic doesn't store prompts or responses at rest after an API response is returned (except to comply with law or combat misuse), does not cover it. Removing transcripts is an action you take yourself, whatever ZDR arrangement your organization has for the Claude API.

There is one exception to this exclusion: self-hosted Claude Managed Agents. In the self-hosted setup, you store the transcripts yourself.